An internal assistant at a video streaming company glues each employee's question onto the end of a block of rules. Reading the logs, the developer can barely see where the instructions stop and the question starts, and wants a template with a clear slot for it.

Anthropic's AcmeBot example of role prompting for Claude has such a slot. Its user turn introduces the question with one sentence, then places a template placeholder inside XML tags:

```text
Here is the user query for you to respond to:
<user_query>
{{USER_QUERY}}
</user_query>
```

`{{USER_QUERY}}` is the placeholder that stands for the end user's actual question, and the `<user_query>` tags mark where that text begins and ends. In the example, the rules for interaction come after the closing tag. The developer adopts this layout for Claude Platform requests, filling in the placeholder with each employee's message.